A flower wholesaler's deploy tool counts its own requests and knows that it is far below any ceiling. Its author therefore treats "too many requests" as impossible and aborts the run when one arrives during a rollback.

A `429 Too Many Requests` from the Plugins API for Claude Enterprise has more than one cause. It can mean that a per-minute rate limit was exceeded. An upload, a served-version change (such as this rollback), or a marketplace validation can also receive it when the service briefly has no capacity for another one. An upload receives it as well when the organization has exceeded its content-scan rate.

The tool does not need to tell these apart, because the handling is identical. It reads the `retry-after` header, which gives a number of seconds, waits that long, and sends the request again.